The live progress pane is an early-access feature of the Code Modernization plugin for Claude Code. It sits beside the transcript and shows the map of the code, how far each part has got, each built module's proof verdict and what to run next. It works in any language and for any of the plugin's three ways of building. The pane needs Claude Code's early-access function hooks, which are enabled at startup:

```
CLAUDE_CODE_ENABLE_FUNCTION_HOOKS=1 claude
```

Without the flag, nothing changes.